# Worked example: interpreting a `capabilities` array

A TypeScript Agent SDK application logs the `capabilities` field of its init message, `SDKSystemMessage`. The field names the protocol behaviors that the running Claude Code CLI implements. Suppose the log shows:

```json
[
  "interrupt_receipt_v1",
  "interrupt_cancel_queued_v1",
  "sdk_mcp_manifests",
  "sdk_mcp_tools_list_changed"
]
```

**Can the app show what was waiting when a user pressed stop?** Yes. Because `interrupt_receipt_v1` is listed, `interrupt()` resolves with an `SDKControlInterruptResponse` receipt naming the messages that were pending at the moment the interrupt arrived.

**Can it drop those queued messages too?** Yes. `interrupt_cancel_queued_v1`, which requires Claude Code v2.1.219 or later, means an `interrupt` control request with `cancel_queued: true` cancels the messages that would otherwise be reported under `still_queued`. The receipt lists them under `cancelled`.

**Will a tool added later reach Claude?** It will if the app's in-process SDK MCP server sends a `tools/list_changed` notification. Under `sdk_mcp_tools_list_changed`, that notification makes Claude Code list the server's tools again.

**What does `sdk_mcp_manifests` allow?** The `initialize` control request accepts `sdkMcpServerManifests`, meaning MCP handshake results captured from the app's in-process SDK MCP servers. Claude Code advertises this capability and the previous one in v2.1.286 or later.

**Can a skipped question be marked?** Not in this session. Marking a skipped `AskUserQuestion` question with `unanswered` depends on `ask_user_question_unanswered_v1`, which is missing from the array. Claude Code advertises it in v2.1.312 or later. The SDK version tracks the bundled Claude Code version by patch number, so an app that uses the bundled binary would need Agent SDK v0.3.312 or later.